# Planning memo: live output across four codebases

**Situation.** A team maintains Claude integrations in Ruby, Java, PHP and Rust and wants each to display responses incrementally while tools run. The candidate is the SDK tool runner, a beta helper that executes tool calls and handles the request and response cycle. Streaming from it is offered in the Python, TypeScript, C#, Go, Java and Ruby SDKs, which covers two of the four codebases.

**Ruby: proceed.** Create the runner with `client.beta.messages.tool_runner(...)` and call `each_streaming`. Text arrives in `Anthropic::Streaming::TextEvent` as `event.text`, and JSON fragments arrive in `Anthropic::Streaming::InputJsonEvent` as `event.partial_json`.

```ruby
runner.each_streaming do |stream|
  stream.each do |event|
    case event
    when Anthropic::Streaming::TextEvent
      print event.text
    when Anthropic::Streaming::InputJsonEvent
      print event.partial_json
    end
  end
  puts
end
```

**Java: proceed, and close every stream.** On a `BetaToolRunner`, `runner.streaming()` hands over a `StreamResponse<BetaRawMessageStreamEvent>` for each turn. Closing each one after use is the caller's job, which a `try (stream)` block inside the loop handles.

```java
for (StreamResponse<BetaRawMessageStreamEvent> stream : runner.streaming()) {
    try (stream) {
        stream.stream().forEach(event -> IO.println("event: " + event));
    }
}
```

**PHP: blocked for runner streaming.** The PHP SDK has a tool runner, created with `$client->beta->messages->toolRunner(...)` and iterated message by message, but streaming is not currently available with it.

**Rust: a different design.** The Rust SDK includes no tool runner, with or without streaming. That codebase uses the manual tool-use loop, in which the application itself handles tool calls, tool results and conversation management.

| Codebase | Tool runner | Streaming from it |
| --- | --- | --- |
| Ruby | Yes | Yes |
| Java | Yes | Yes |
| PHP | Yes | Not currently |
| Rust | No | No |